Neither a Model Context Protocol (MCP) client nor the LLM may be able to see what a page shows or what the user types there when the page was opened through URL mode elicitation, the feature by which servers send users to external URLs. The MCP 2026-07-28 specification makes this secure opening a MUST for clients. A developer building an iOS client can follow its example: `WkWebView` fails the requirement, and the component that meets it is `SFSafariViewController`.